**Decision guide: which part of the Claude Code ROI Measurement Guide answers your question?**

The Claude Code ROI Measurement Guide in anthropics/claude-code-monitoring-guide covers five areas related to the return on investment (ROI) of Claude Code. Match your question to one of the cases below.

**You are new to the repository.** Begin with `claude_code_roi_full.md`. This file is the complete implementation guide, and it offers detailed setup instructions along with real-world examples and actionable insights.

**You are not collecting any data yet.** Go to telemetry setup, where telemetry means gathering usage measurements. The guide supplies a complete configuration for Prometheus and OpenTelemetry. The Docker Compose and metrics collection setup lives in `docker-compose.yml`, `prometheus.yml` and `otel-collector-config.yaml`.

**You want to know what Claude Code costs.** Cost analysis is the relevant area, with real usage patterns and pricing breakdowns across different plans. The cost metrics tracked are total spend, cost per session and cost by model. A separate group, token usage, follows input/output tokens and cache efficiency.

**You want to measure developer efficiency.** The productivity metrics area gives the key indicators for that purpose.

**You need to state the return.** The ROI calculations area provides a framework for calculating return on investment.

**You need reports to be produced automatically.** Automated reporting, the fifth area, deals with productivity reports.